AWS KMS handles a disabled key and a key scheduled for deletion differently, and so does the fix for an Enterprise Frontier Safeguards (EFS, beta) customer-owned Amazon S3 bucket. A disabled key only needs enabling. A key scheduled for deletion needs two steps: cancel the deletion within the waiting period that was chosen, 7 to 30 days, and then enable the key, as AWS leaves it disabled after the cancellation. Once the waiting period runs out, AWS KMS deletes the key, and what it encrypted can't be read by anyone.